# Design note: handling the outcomes of Add RBAC Group Member

An internal tool for a Claude Enterprise organization needs to put Users into RBAC Groups. It calls Add RBAC Group Member, `POST /v1/organizations/rbac_groups/{rbac_group_id}/members`, which is listed with the beta organization endpoints of the Claude API and is available to Claude Enterprise organizations alone. This note sets out how the tool treats each kind of reply.

**Success.** The endpoint returns a `BetaRBACGroupMember` object. In Anthropic's example of an HTTP 200 response, the object has `type` set to `"rbac_group_member"`, the identifiers `rbac_group_id` and `user_id`, an `email` such as `"user@example.com"`, and a `created_at` timestamp such as `"2024-10-30T23:58:27.427722Z"`. The tool shows the email and the group ID to the administrator as confirmation.

**Endpoint-specific errors.** The tool branches on `error.details.error_code` in the response body and does not rely on the status alone. Status 400 covers two separate codes, `rbac_group_grants_owner_access` and `rbac_group_owner_access_unconfirmed`, and only the body field tells them apart. Status 403 can come with the code `sandbox_egress_restricted`. Each of the three codes gets its own branch, and the tool displays the exact code to the administrator.

**General errors.** A fallback branch is required as well, because any Claude API method, this one included, can return the general HTTP errors. The tool routes every failure that lacks one of the three listed codes to this branch and records the HTTP status along with the response body.